# Decision Guide: Should Claude Debug Your Production Errors Automatically?

Claude's usefulness extends past the code editor. It can monitor a production application and fix errors automatically as they occur, so that issues can be resolved before users feel them. The questions below help you judge whether an automated debugging workflow, built as a GitHub Action, suits your project.

**Do you want to learn about errors earlier?** Proactive monitoring catches errors before you are aware that they exist, and because the workflow runs automatically it keeps picking up new issues as they arise.

**Is log hunting consuming your time?** The workflow eliminates manual log searches and debugging sessions.

**Do you need a record and a checkpoint?** Each fix includes a detailed explanation, and each arrives in a pull request that you can verify before merging.

**Does your setup fit the five stages?** The GitHub Action proceeds in this order:

1. Setup, in which it checks out the repository, installs dependencies, and sets up Claude.
2. Log analysis, which draws on CloudWatch logs.
3. Error processing.
4. Fix implementation.
5. Pull request creation.

A project whose code is in a GitHub repository and whose production logs are in CloudWatch matches these stages.

**Does your application produce many errors?** Plan for volume when building the workflow. Set a reasonable cap on how many errors are processed so that the run stays within Claude's context window, the amount of content it can work with at once. Add logic that deduplicates similar errors as well.